**A cron job I inherited calls a binary named `axt-verify`. What is it, and who maintains it?**

`axt-verify` is Anthropic's open-source verifier for the Access Transparency transparency log, and its source is at https://github.com/anthropics/axt-verify. The log, which is in beta, is an append-only, signed record of your organization's Access Transparency events, read through the Compliance API. The tool checks that no event was removed or altered after it was committed to that log.

Your job needs `ANTHROPIC_COMPLIANCE_ACCESS_KEY` set, because without it the tool exits with status `2`. Check the installed release as well: it has to rebuild the newest leaf version your log writes, where the leaf version is the first byte of a log entry and says which fields the entry commits to.